**My prompt says "look, don't modify." Are outside sites safe from changes?**

*The Claude Managed Agents agent has `unrestricted` networking and I told it just to load pages.*

Loading a page isn't always harmless to the site. On some sites, a request that does nothing but fetch a URL can change data, so a fetch-only task in an `unrestricted` sandbox is not guaranteed to be read-only. Remember also whom the agent represents: it acts on your behalf. Its actions can create accounts and records on a site, or violate that site's terms of service. An instruction in the prompt relies on model behavior, which is not a security control. If you can list the sites, `limited` networking with `allowed_hosts` narrows where this can happen. Managed Agents is in beta.